An `ekey_...` ID identifies an external key, the Claude Admin API resource for customer-managed encryption keys (CMEK). In the Python SDK, passing that ID to a workspace update attaches the key to the workspace. The workspace ID goes first as a positional argument, and the key ID follows as the keyword argument `external_key_id`. The call sits under `client.beta.organization`, which SDK releases include from August 26, 2026 on.

```python
client.beta.organization.workspaces.update("<workspace-id>", external_key_id="ekey_...")
```